**Why an idle session isn't ready to delete**

Deleting a session as soon as it goes idle can lose an agent's work on a self-hosted Claude Managed Agents server. Idleness can come before the server has stored the output files, and removing the session removes those files. To get everything through the preview Files API, let the turn finish, then wait for the `session.files_synced` event, look for `session.error` events, and finally list and download the outputs, sending the `self-hosted-files-2026-12-09` beta along the way.